While building an inventory dashboard for a hotel chain, a developer notices that some of the company's Claude add-ons seem to belong to the company and others to individual staff. She wants to group them by where they are kept and who controls them.

The Plugins API, available to Claude Enterprise organizations only, models this grouping as the marketplace. A marketplace is a container of plugins, the packages that extend Claude for members, and each marketplace has two properties: an owner and a source. The organization owns its marketplaces, and any member can also have personal marketplaces. The source says how plugins arrive, by upload or by synchronization from Git.

For the dashboard, she lists marketplaces with `GET /v1/organizations/plugin_marketplaces`, using an Enterprise Admin API key with `read:plugins`. She then groups plugins by the `marketplace_id` field on each plugin object.